Windsor.ai for Finance does more than report. The Claude plugin, made by Windsor.ai, can also write to two of its services. In Stripe it creates customers and subscriptions. In QuickBooks it works on transactions, which it can create, import, update, recategorize, void and delete.